**Briefing for Investigators: Duties Toward Enrolled Participants**

Anthropic's clinical-trial-protocol skill (anthropics/healthcare repository) writes several participant-facing duties into the safety sections of its protocols. Those protocols are preliminary and do not represent FDA or institutional review board (IRB) approval.

**The SUSAR trigger.** The skill defines a Suspected Unexpected Serious Adverse Reaction (SUSAR) by three conditions holding together: the event is serious, unexpected and related. Such events get expedited handling. The sponsor reports them to FDA within regulatory timeframes, and investigators at every site are notified.

**Telling participants.** A SUSAR at any site is one reason to inform participants under subsection 8.3.7. The other two are new safety information that may affect risk/benefit or willingness to participate, and a protocol amendment that addresses new risks. The investigator gives notice, supplies a written summary, takes questions and records the notification in the study records.

**Consent.** Newly identified risks lead to an amended informed consent form, which is submitted to the IRB for approval. People already enrolled go through re-consent, and new participants sign the updated form. Withdrawal is always the participant's right, and new safety information may prompt some to use it.

**Pregnancy.** Once a pregnancy is confirmed, the intervention stops immediately. Follow-up runs to one of five outcomes: live birth, miscarriage, elective termination, ectopic pregnancy or stillbirth, and a male participant's partner's pregnancy is also followed to outcome. Two further steps depend on the participant's choice. Infant health at birth is collected only with consent, and joining a pregnancy registry, if one exists for the intervention, is encouraged but voluntary.